Tomás built a dashboard table with exactly 50 slots for his studio's Claude costs, and it overflowed as soon as he split spend by kind of token. Nothing is broken. On the Claude API's Get Cost By Dimension endpoint, `limit` sets rows per page, from 1 to 1000 with a default of 20. However, the fan-out rows that grouping on `cost_type` or `token_type` produces do not count toward it, so the `data` array can be longer than `limit`.

```http
GET /v1/organizations/analytics/cost?starting_at=2026-09-01T00:00:00Z&group_by[]=model&group_by[]=token_type&limit=50
anthropic-beta: analytics-usage-cost-2026-08-24
```

His code should size the table from the length of `data`. The endpoint is in beta and takes an API key with the `read:analytics` scope or an Admin API key. Organizations with HIPAA readiness enabled get a 400 error from it.